Two chess-coaching agents belong to the same small company. One has ten short chats with students, the other has sixty long game reviews. The developer wants Claude to consolidate each agent's notes and searches in vain for a flat per-job price to put in the budget.

Dreams, the research-preview feature of Claude Managed Agents that rebuilds a memory store from past session transcripts, are billed by token. The rates are the standard API token rates of the model selected for the dream, so a run on Claude Opus 5.6 is charged at Claude Opus 5.6 rates and a run on Claude Haiku 5.5 at Claude Haiku 5.5 rates. Cost scales roughly linearly with the number of input sessions and with their length. The sixty long reviews will cost considerably more than the ten short chats on the same model, and each dream's `usage` field reports the exact totals.